What Claude may do inside AGRI, the cloud farm-management platform, depends on who is connected. Every action carries the permissions of the connected user and stays within that user's tenant, and an AGRI account is a prerequisite. These are the access conditions stated in the Claude marketplace listing for the connector named agri-mcp.tcit.cl.